**Why don't I see any partial text on my Managed Agents event stream? I also looked through the event history and found nothing there.**

Previews are opt-in per connection. In Claude Managed Agents (beta), the `event_start` and `event_delta` events, which preview an event while it is being produced, are sent only on stream connections that request them through the `event_deltas[]` query parameter. It accepts `agent.message` and `agent.thinking` and may be repeated:

```bash
curl -g "https://api.anthropic.com/v1/sessions/$SESSION_ID/events/stream?event_deltas[]=agent.message" \
    -H 'anthropic-version: 2026-10-21' \
    -H 'anthropic-beta: managed-agents-2026-04-01' \
    -H "Authorization: Bearer $ANTHROPIC_API_KEY"
```

The history result is expected too. Neither `event_start` nor `event_delta` ever appears in a session's event history, whether or not a connection opted in.